**My teammate says sampling parameters were an SDK removal, and I say it was an API removal. Who wins?**

You are each describing a different version. The `anthropic` Python SDK 1.x removed `temperature`, `top_p` and `top_k` from its method signatures. That release sends API version `2023-06-01`, and this API version did not drop them: acceptance there depends on the model. Claude Sonnet 4.6 accepts them, for example, while Claude Opus 4.7 and later return a 400 for any request that carries one.

API version `2026-10-21`, which the Python SDK 2.x sends, is where the Claude API itself rejects all three parameters, on every model. So your teammate is right about SDK 1.x on `2023-06-01`, and you are right about requests that send `2026-10-21`.